**Q: I remember Pro subscribers having to pay extra to use Opus 4.5 in Claude Code. Was that the permanent arrangement?**

No, it changed nine days later. Claude Code 2.0.51, released November 24, 2025, added the Opus 4.5 model, and at that point Pro users could purchase extra usage to get access to it. Claude Code 2.0.58, released December 3, 2025, then gave Pro users Opus 4.5 as part of their subscription.

The 2.0.51 release brought other news too. It introduced Claude Code for Desktop, with the download at https://claude.com/download, and it updated usage limits for Claude Code users to give them room to try Opus 4.5.